# Briefing for a quoting department: RFQ intake in Claude for Manufacturing

**The plugin.** Claude for Manufacturing is published in Anthropic's GitHub repository anthropics/claude-plugins-official. It has twelve skills for work such as diagnosing breakdowns, reporting the morning numbers, writing nonconformances and 8Ds, and quoting make-to-order jobs.

**Its status.** According to its README, the plugin is a reference implementation, provided AS IS and without warranty. It is not actively maintained or monitored, it is not accepting contributions, and issues and pull requests may not receive a response.

**The problem that intake addresses.** Requests for quotation (RFQs) reach a plant in no standard format, and the customer-inquiry-intake skill exists to solve that. Its reference file arrival-formats.md says of the task: "The extraction is mechanical, high-volume work, and it is currently done by the most expensive person in the department."

**Mixed requirements in one package.** The skill regards it as normal for parts in the same RFQ package to have different delivery dates, different quantities and different certifications. Its contract holds dates per line for that reason, so each part in a package can keep its own date.

**Revised requests.** When an RFQ revises an earlier one, the skill tells Claude to detect this and link the two by setting `supersedes_rfq`, instead of creating a duplicate. The failure it describes is a revision that quietly becomes a second inquiry. The plant then quotes the same job twice against different requirements and sends the customer both quotes.